An engineering manager, Oluwaseun, surveys how his developers reach Claude Code. Some use it inside their editor, some send traffic through an internal proxy, and one squad runs it through the company's cloud provider. Everything works, and the company has Anthropic's Business Associate Agreement (BAA) in place for Claude Enterprise.

All three setups are available but not covered under the BAA. That applies to the Claude Code extensions for VS Code and JetBrains, to Claude Code through an LLM gateway or a custom base URL, and to Claude Code through Amazon Bedrock, Google Cloud's Agent Platform or Microsoft Foundry. With Claude Enterprise, the eligible surfaces are the terminal (via Claude Enterprise sign-in) and the Code tab of Claude Desktop. They qualify when the Primary Owner has applied the HIPAA configuration, or when zero data retention (ZDR) is enabled, which is for qualified accounts.